A caterer with six employees uses AI by trial and error. One day she asks it about competitors, the next she works through her sales figures, and now and then she tries it on routine chores. Each attempt feels unconnected, and she would like one approach that carries across all three kinds of work.

AI Fluency for Small Businesses, a course on Claude Academy, matches that need. It takes one framework, called the 4D Framework, along with the framework's loops, and applies them to research, business data and everyday workflows. Those three areas line up with her competitor questions, her sales figures and her chores. After working through the course, she can check her understanding with its 7-question final quiz, which revisits the framework, its loops and these applications.